A data engineer at a gym chain moved her membership CSV out of the prompt and into Claude's sandbox. She wants the request to bring back one total, not a printout of the table she worked to keep out.

With the Claude API's code execution tool, where Claude runs code against a file mounted from the Files API, the goal is for only the answer to reach the context window. The prompt should say so explicitly. The Claude Cookbook's cost optimization guide (August 9, 2026) put this instruction after its question:

```text
Write a single pandas snippet that reads the mounted CSV, filters, and prints only the numeric total. Do not preview, describe, or print any rows or columns of the data itself.
```

She can place the same wording in the text block that accompanies the `container_upload` block, directly after her question about membership revenue.